Splitting documentation into chunks loses context, which matters when a site runs to hundreds of pages of API, SDK, tutorial and reference material. Mintlify avoided chunking by handling whole documentation codebases in one request, and Anthropic's case study says its AI assistant's answers were more accurate and contextually relevant as a result. What made this possible, and what the case study called essential, was the extended 200k context window in Claude Opus 4.5.